# Effort, speed and location: tuning the model behind a Claude Managed Agents agent

An agent in Claude Managed Agents (beta, header `managed-agents-2026-04-01`) is a reusable, versioned configuration. Its required `model` field accepts two shapes. A plain ID string such as `"claude-opus-5-6"` names the model and nothing more. An object names the model in `id` and holds settings beside it. `effort`, `speed` and `inference_geo` all live in that object, so using any of them means giving up the string form.

**Effort.** Five level strings are accepted: `low`, `medium`, `high`, `xhigh` and `max`. The level can also be written as an object such as `{"type": "high"}`. This value runs Claude Opus 5.6 at high effort:

```json
{"id": "claude-opus-5-6", "effort": "high"}
```

**Speed.** Fast mode is switched on by setting `speed` to `"fast"`. The chosen model has to support fast mode on Claude Managed Agents, and the mode is billed at premium pricing.

```json
{"id": "claude-opus-5-5", "speed": "fast"}
```

**Location.** `inference_geo` pins where inference runs, and its values are `"us"` and `"global"`. An agent that leaves the field unset is not tied to any geo. Each model request looks to the workspace's default inference geo as it stands when that request is served, so the default at agent creation time is not captured or remembered.

A fully specified object combines the three settings:

```json
{"id": "claude-opus-5-6", "speed": "standard", "effort": "high", "inference_geo": "global"}
```

Some agent configuration behavior differs on Amazon Bedrock, where Claude Managed Agents has its own guide.